**Counting the blocks that failed but weren't stopped**

How many invalid thinking blocks did Claude Fable 5.1 receive in a request that returned no error? With the Claude API beta header `thinking-binding-controls-2026-08-01` on and `prefix_mismatch_behavior` unset, each block that failed the prefix check and reached the model is listed once in `input_transformations`. Count the entries whose `type` is `thinking_mismatch_allowed`. This response reports one:

```json
{
  "input_transformations": [
    {
      "type": "thinking_mismatch_allowed",
      "path": "messages.1.content.0",
      "reason": "prefix_binding_mismatch"
    }
  ]
}
```